**How to Recover from Errors in Subskill 2 of the Prior Authorization Review Skill**

Subskill 2 (Decision & Notification) of the Prior Authorization Review skill, in Anthropic's anthropics/healthcare GitHub repository, reads the assessment produced by Subskill 1 and writes the final decision. Its error handling covers two failures, one on the way in and one on the way out.

**If the assessment is missing.** The required input is `waypoints/assessment.json`. When that file is absent, the skill's error-handling instructions have Claude display this message:

```
Assessment file not found - Subskill 1 must be completed first. Return to main menu.
```

Go back to the main menu and complete Subskill 1 before starting Subskill 2 again.

**If the files cannot be written.** Subskill 2 creates `waypoints/decision.json`, which records the final decision, and a provider notification saved as `outputs/notification_letter.txt` or `.pdf`. A failed write calls for this message, with the underlying error in place of the bracketed text:

```
Cannot write decision files - Error: [message]
```

Claude is instructed to suggest three things to check:

1. Whether the output directories exist.
2. Write permissions.
3. Disk space.

It then asks whether you want to retry.

**Before treating the run as finished.** Successful writing of all files is one item on the subskill's quality checklist. Confirm the others as well: a final decision has been determined, the provider letter has been generated, and the decision file has been created. Then check the item for the outcome at hand, which is a generated authorization number for an approval, documented reasons for a denial, or specific documentation requests for a pended (held open) case.